**I tried renewing our Claude Enterprise MCP tunnel certificate and the log says `run init first`. A colleague once got `setup did not finish the change to a new CA`. Do I need a fresh token to fix these?**

That depends on who created the certificate authority (CA). Both messages mean setup has to run, and there are two cases. If the tunnel's setup component created the CA, run setup with a new token. If you created the CA yourself, just run setup again, which requires no token.

Afterward, repeat the renewal. Don't be surprised if it skips: that is what it does when the setup run has already issued a new certificate.